**Q: `~/.claude.json` changed and I never opened it. What is this file, and why is Claude Code writing to it?**

That's expected. `~/.claude.json` holds your account details, per-project trust decisions, your personal Model Context Protocol (MCP) servers and UI toggles. Claude Code reads it at session start for your preferences and MCP servers, and writes back to it when you change a global config option in `/config` or trust a project folder. Either action would explain the change you saw. It is a different file from `~/.claude/settings.json`, which holds permissions, hooks, model and environment variables for all your projects.